**Q: I assumed the Claude Tag bundle repositories call gives back a plain array of repo objects. My parser expects that. What's the real shape?**

The response is one object, and the repositories inside it are strings. Get Bundle Repositories, the beta Claude API endpoint at `GET /v1/organizations/claude_tag/bundles/{bundle_id}/repositories`, returns a `BetaClaudeTagBundleRepositories` object with four fields:

- `type`: always the value `"bundle_repositories"`
- `bundle_id`: a string
- `repositories`: an array of strings
- `read_only_repositories`: an array of strings

Your parser needs to read two separate string arrays from that object. `repositories` holds the GitHub repositories to which the Claude Tag Bundle grants Claude write access, and `read_only_repositories` holds those with read-only access.